Confirming that a webhook request really came from Zoom depends on two HTTP headers: `x-zm-signature`, which carries the HMAC signature, and `x-zm-request-timestamp`. A sample request includes lines like these:

```http
x-zm-signature: v0=a05d830fa017433bc47887f835a00b9ff33d3882f22f63a2986a8es270341
x-zm-request-timestamp: 1658940994
```

A request lacking either header fails the check. In the Express.js webhook server example of the Zoom plugin, in Anthropic's knowledge-work-plugins repository, the function that returns false in that case is `verifySignature`.